# Code review: a weather agent on the Go SDK tool runner

The pull request uses the Anthropic Go SDK's tool runner, created with `client.Beta.Messages.NewToolRunner`, which loops between Claude and the tool handlers.

```go
func handler(ctx context.Context, input MyInput) (anthropic.BetaToolResultBlockParamContentUnion, error) {
	if input.City == "" {
		log.Fatal("city is required")
	}
	// ...
}

for message, err := range runner.All(ctx) {
	// ...
	turns++
	history = append(history, message)
	if forecastReady {
		runner.Params.Tools = newTools
	}
}
```

**1. Do not assign to `Params.Tools`.** This runner uses a message thread, the default, and the field cannot change between turns there. Setting `DisableThread` would permit the assignment but invalidate the prompt cache for the entire conversation. Call `runner.AddTools(forecastTool)` instead. Like `AddToolParams`, `RemoveTools` and `RemoveToolsByNames`, it preserves the cache, leaves `Params.Tools` alone and notifies the model through a `role: "system"` message. Add `anthropic.AnthropicBetaInlineTools2026_09_15` to `Betas`, because these methods need that beta.

**2. Return the error rather than exiting.**

```go
return anthropic.BetaToolResultBlockParamContentUnion{}, errors.New("city is required")
```

The runner turns a returned error into a tool result with `is_error: true` and sends the message to Claude, which can then recover or try another approach.

**3. Expect the handler to overlap with other calls.** When one message requests several tool calls, such as the weather for three cities, the runner executes them in parallel with an `errgroup`. It handles context cancellation and returns the results in the correct order, so no sorting code is needed.

**4. Drop the manual bookkeeping.** The runner already exposes its state:

```go
lastMsg := runner.LastMessage()  // most recent assistant message
messages := runner.Messages()    // copy of the full history
count := runner.IterationCount() // iteration count
done := runner.IsCompleted()     // whether the run has completed
```

Because `Messages()` hands back a copy, use `runner.AppendMessages` when the goal is to add to the conversation.